The request router, safety classifiers and sampling logic are examples of the serving infrastructure that surrounds a Claude model. Unlike the model weights, which are fixed for a given model ID, these components can change over time. An update to them occasionally produces minor differences in observable behavior while the ID and weights stay the same. If a previously stable model ID starts behaving in unexpected ways, an infrastructure update is the most likely explanation.